Android users who wanted Anthropic's strongest model in mid-July 2024 gained a way to reach it on their devices. On July 16, 2024, the model that Anthropic called its most powerful was Claude 3.5 Sonnet, and the company included it in a new app for Android released that day. That app, the route to Claude 3.5 Sonnet on Android at launch, was the Claude Android app.